Ingrid edits a team's model allowlist on the server that feeds settings to Claude Desktop, then watches a colleague's open app. After the app's next check-in nothing has changed, and she wonders whether her edit was saved.

A delay here is expected with a bootstrap server, the HTTPS endpoint that returns each user's configuration. A running Claude Desktop app re-checks that endpoint in the background, at the interval set by `configRecheckIntervalMinutes` (10 minutes by default). It acts on a changed response only after two consecutive re-checks come back with matching values, so a single sighting of the new allowlist is not enough.

Bumping the expiry timestamp will not trigger anything either. When `expiresAt` is the only difference between responses, Claude Desktop counts the response as unchanged.